# Questions about Claude Code on a phone

**Can I type `/resume` in the Claude mobile app?**
No. It belongs to Claude Code's local-only commands, and those don't work from the Claude app for iOS or Android. The app otherwise covers most of what a session needs.

**Is the Claude app the only way to reach Claude Code from my phone?**
Channels are another route. With Claude Code Channels, you send Claude a question from Telegram, Discord, or iMessage, and your own machine runs the work.

**How can I hand a colleague a session that is already set up?**
Append parameters to `https://claude.ai/code/new`. The link takes them to the app's page for a new Claude Code session, where a prompt (`q`, alias `prompt`), a GitHub repository (`repo`), a branch (`branch`, which requires `repo`), a permission mode (`mode`), or a model (`model`) can be filled in beforehand.

**Will my colleague always get the model I put in the link?**
Not always. The `model` parameter requires iOS app version 1.261109 or Android app version 1.261118, or later. Even then, three situations make the app keep your colleague's default model. The first is that their model picker doesn't let them choose the linked model. The second is that their organization sets the model. The third is that the linked model supports the Auto permission mode and their default model doesn't. On some Android accounts, a linked model without Auto mode support is ignored as well.

**What if my colleague doesn't have the app?**
The browser opens the link and reads the prefill parameters for claude.ai/code, but `branch`, `mode`, and `model` have no effect there.